Finance is the listed owner of any earn-out milestone or payment date found in the post-closing integration tracker. Such entries serve as reference dates and do not measure how the earn-out is performing, because the business is what drives those numbers. The integration-management skill in Anthropic's corporate-legal plugin (claude-for-legal repository) sets this rule and names earn-out performance tracking as outside its scope.